A logistics team runs a shipment-rerouting agent on Claude Platform on AWS. They have been writing "keep it short" in the prompt to restrain long runs, and they want to give Claude an actual token number for the whole job.

A task budget does that. It is an advisory token allowance for a full agentic loop, set in `output_config.task_budget` on the Messages API with the beta header `task-budgets-2026-03-13`. On Claude Platform on AWS the feature is in beta for these models:

- Claude Fable 5.2, Claude Fable 5.1 and Claude Fable 5
- Claude Opus 5.6, Claude Opus 5.5, Claude Opus 5, Claude Opus 4.8 and Claude Opus 4.7
- Claude Sonnet 5.6 and Claude Sonnet 5.5
- Claude Haiku 5.5

No Claude Mythos model is listed for task budgets on Claude Platform on AWS, so the team picks from the Fable, Opus, Sonnet and Haiku models above.